**Q: What does CodeRabbit use Claude for, and why does Vercel come into it?**

CodeRabbit builds on Claude to validate AI-generated code, so that engineering teams can control what ships. Vercel enters because of how CodeRabbit's agents work: they write and test code, which means they need a safe place to run it. CodeRabbit runs those coding agents on Vercel, using Vercel Sandbox for isolated execution and Vercel Workflows for coordination. Anthropic described this setup in its September 23, 2026 article on Claude Marketplace, through which CodeRabbit also expanded its Vercel plan using its Anthropic commitment.